# How to register an end customer with Create User Profile on the Claude API

A platform that calls Claude on behalf of its own customers can register each customer as a user profile. The Create User Profile endpoint, `POST /v1/user_profiles`, is listed among the Claude API's beta endpoints. It records one end customer and returns an ID, which the platform sends on the requests it makes for that customer.

**Step 1: describe the customer.** Put `name` and `metadata` at the top level of the JSON body. The account status, country, entity type, onboarding time and your own reference for the customer go inside `external_user_details`.

**Step 2: send the request.** On the direct Claude API, the host is `api.anthropic.com` and the API key travels as a bearer token in the `Authorization` header.

```bash
curl https://api.anthropic.com/v1/user_profiles \
    -H 'Content-Type: application/json' \
    -H 'anthropic-version: 2026-10-21' \
    -H "Authorization: Bearer $ANTHROPIC_API_KEY" \
    -d '{
          "external_user_details": {
            "account_status": "active",
            "country": "US",
            "entity_type": "business",
            "onboarded_at": "2024-11-02T08:15:00Z",
            "reference_id": "user_12345"
          },
          "metadata": {},
          "name": "Example User"
        }'
```

**Step 3: keep the ID.** Success is HTTP 200 with an object whose `type` is `"user_profile"`. Anthropic's sample response carries the `id` value `uprof_011CZkZCu8hGbp5mYRQgUmz9`, which begins with `uprof_`.

**Step 4: check the access type.** The body above never mentions `access_type`, so the profile comes back with `"access_type": "application"`. That default means the profile stands for an individual end-user of the platform's product. If the customer is instead a company to which you resell Claude access, add `"access_type": "passthrough"` to the body.